A company that is billed directly by Anthropic for its Claude Platform organization can have Anthropic also bill it for the Claude usage inside a partner's AI security and enablement platform. Direct billing by Anthropic is the condition, and the step is to link the organization in the partner's product. That product is Runlayer, and the arrangement is called linked billing, which Runlayer supports as a beta.